Choosing when Claude checks its own scientific work is left to the user in Claude Science in Claude, which is in beta. Out of the box, a check happens only on request, a default that helps keep usage under control. Switching on auto-review changes that for anyone who wants it. The feature that performs these checks is called the Reviewer. Team and Enterprise members may find that some features need an admin or aren't offered to their organization.